**Two things before we adopt Claude's progress updates: what's the release stage, and how does the feature stand on data retention?**

Progress updates, the short notes that Claude writes between tool calls, are in beta. Every Messages API request that sets `thinking.display` to `"updates"` has to carry the `thinking-display-updates-2026-08-18` beta, so add it wherever your code builds requests. With the Anthropic Python SDK, you pass it to `client.beta.messages.create`:

```python
betas=["thinking-display-updates-2026-08-18"]
```

As for retention, the feature is eligible for zero data retention (ZDR). That eligibility comes with one caveat: restrictions apply to Covered Models, so check whether the model that you plan to call is one of them.